**Q: I'm writing a cost estimator that covers several Claude models. Can I use one multiplier for reads from the prompt cache?**

A single multiplier will give wrong numbers, because the cache read price depends on the model. Expressed as a share of the base input price, there are three tiers:

- **2.5%:** Claude Fable 5.2, Claude Mythos 5.2, Claude Fable 5.1 and Claude Mythos 5.1
- **5%:** Claude Opus 5.6, Claude Opus 5.5, Claude Sonnet 5.6 and Claude Sonnet 5.5
- **10%:** other models

Store the percentage per model. As a check, Claude Mythos 5.2 at $8 per million input tokens reads from cache at $0.20, and Claude Sonnet 5.6 at $2 per million input tokens reads at $0.10.